**New to the Zoom Video SDK in Unity. What order should I read the Zoom plugin's Unity files in?**

The `zoom-video-sdk-unity` skill, in the partner-built Zoom plugin of the anthropics/knowledge-work-plugins repository, gives a numbered "Start Here" list of nine files:

1. `unity.md`
2. `concepts/lifecycle-workflow.md`
3. `concepts/architecture.md`
4. `examples/session-join-pattern.md`
5. `scenarios/high-level-scenarios.md`
6. `references/unity-reference-map.md`
7. `references/environment-variables.md`
8. `references/versioning-and-compatibility.md`
9. `troubleshooting/common-issues.md`

The path opens with `unity.md`, then moves to two concept files on lifecycle workflow and architecture. A session-join pattern example and high-level scenarios follow. Three reference files come next, covering the Unity reference map, environment variables, and versioning and compatibility. Troubleshooting of common issues is last.